**My memory store on Bedrock has all sorts of paths in it, and I only care about the ones under my notes folder. Can I filter the listing, or do I have to pull everything?**

You can filter it. List Memories, in the Claude API beta on Amazon Bedrock, has an optional query parameter called `path_prefix` that returns only the memories whose path starts with the prefix you give:

```
GET /anthropic/v1/memory_stores/{memory_store_id}/memories?path_prefix=/notes/
```

Leave `path_prefix` out and the call lists the whole store. The prefix must end with `/`. Be careful about what you put in it: the value appears in request URLs, so it must not include secrets or personally identifiable information.